Resource management in SEP-1686, the Model Context Protocol Tasks proposal created 2025-10-20, is a set of SHOULD-level duties for receivers, the side running tasks. They enforce a limit on concurrent tasks per requestor and a maximum `keepAlive` duration (how long results are retained after completion) to prevent indefinite retention, and they document both maximums. Expired tasks are cleaned up promptly to free resources, and resource usage gets monitoring and alerting. The proposal records the experimental tasks feature of the `2025-11-25` specification.